Dana runs a two-person startup on a tight budget. She wants to know roughly what a fine-tuning run will cost, watch it while it runs, keep the result safely stored, and later run the model on her own machine. The key features listed for the Hugging Face Skills plugin speak to each concern. Cost estimation tools address the budget question, and real-time training monitoring lets her follow a run in progress. Automatic model saving to the Hugging Face Hub covers storage of the result. GGUF conversion is listed for local deployment, which is the feature relevant to running the model herself. The listing also names multi-GPU support. To use these, Dana would install the plugin for Claude Code, authenticate with an HF_TOKEN from a Hugging Face account, and start fine-tuning on cloud GPUs with /hugging-face-model-trainer.